The owner of a twelve-person landscaping company has noticed that nearly every AI demo he watches assumes a large IT department or a startup budget. He wonders whether any AI developer is thinking about firms like his.

Lina Ochman, Head of U.S. SMB at Anthropic, made the same observation in her September 10, 2026 article "What 1,000 small business owners taught us about AI." She wrote that most AI tools and training are built for large companies and venture-backed startups, even though small businesses generate 44% of U.S. GDP and employ close to half the private-sector workforce. Those businesses, she said, have largely been left to figure it out alone. Ochman said that because Anthropic is a public benefit corporation, part of its job is helping frontier AI reach small businesses and entrepreneurs on the same timeline it reaches the Fortune 500.